Saying "Start a 20-minute timer for my workout" in a Claude chat on Android starts the timer automatically, and a request for an alarm creates it the same way. Cooking, workouts or any other activity can be timed like this on every Claude plan. The usual notification arrives when time is up, because the alarm or timer that Claude sets is handled by the Android device's Clock app.